**"It says Ready" versus "it says available"**

On a call at a board-game retailer, one engineer reads "Ready" from her browser while another reads `available` from his script's output. They suspect they're looking at different buckets.

They're seeing one status under two names. For customer-owned storage in Enterprise Frontier Safeguards (EFS, in beta), the Admin API calls Anthropic's record of your bucket an External Storage. Each of its `status.type` values matches a label under **Storage destinations** in the Claude Console:

| `status.type` | Console label |
| --- | --- |
| `pending_configuration` | Needs setup |
| `available` | Ready |
| `active` | Active |
| `draining` | Draining |

`available` means that the bucket is activated and no workspace uses it, so the retailer can attach it. Had the script printed `pending_configuration`, the bucket would be registered but not yet activated.